# What the `content` value adds to spans

`content` is how the Anthropic SDK names Full content, the more revealing of the two content modes in Claude API OpenTelemetry tracing. It keeps everything that Metadata only records and adds model prompts and responses to spans, the individual steps of a trace. With that text you can read full conversations, work out why a run failed or was slow, and build evals from real traces. Your observability platform's own access and retention settings govern the stored content, so confirm that they meet your organization's requirements.